# Folder trust and inline MCP servers in Claude Code agent files

A Claude Code agent file can list MCP servers in its `mcpServers` field. An *inline* server is defined in full inside the file, while a *reference* is a string naming a server you have already configured. Whether Claude Code loads an inline server depends on where the file came from.

For agent files in a project's `.claude/agents/` directory, or in the `.claude/agents/` of a directory added with `--add-dir`, inline servers load only after you trust the folder that holds the file. Claude Code loaded such servers without a trust check before v2.1.238.

Two forms of trust do not satisfy the rule. One is trust granted to a parent folder. The other is the automatic trust that a `-p` or SDK session receives for hooks in settings files. An `--add-dir` directory that lies outside your trusted workspace's repository also needs a trust entry of its own, because its agent files don't inherit the workspace's trust.

While the folder remains untrusted, Claude Code skips all inline servers in that agent file. It also records in the debug log the exact `projects["<path>"].hasTrustDialogAccepted` key for `~/.claude.json`, which identifies the path in question.

Some servers load with no check on the folder at all:

- A reference by name to a server you already configured.
- An inline server in an agent file from `~/.claude/agents/`.
- An inline server in an agent you pass with `--agents` or the SDK `agents` option.
- An inline server in an agent that managed settings supplies.